A developer who wants to adjust Claude's effort level right after an ordinary `assistant` reply may expect a placement error, since a system entry with text is not accepted there. No such restriction applies when the entry's content is empty and effort is all it sets. It renders nothing at that position, can follow any turn, and can even lead the `messages` array, provided it is placed after all previously sent messages. The Claude Messages API treats this as an effort-only mid-conversation system message, supported on select models.